An infrastructure engineer named Priya is sketching an architecture diagram before her company changes its Claude Enterprise setup. She is stuck on one box: when Claude runs code for two different employees, or for one employee in two conversations, where does it run, and what happens when someone walks away for lunch?

In the unified Claude experience, which merges Chat and Cowork, code and file work happens in an isolated cloud sandbox. Each conversation that needs a sandbox gets its own virtual machine, managed by Anthropic, so Priya draws one machine for each such conversation. After a few minutes idle, the machine stops and its disk is saved as an encrypted snapshot. Conversations start as a chat, and Claude usually stays there for questions, brainstorming, and summarizing pasted text.